The manager of a warehouse wants the shipping office's meeting room to have its own number, and wants an outdated number taken off the break-room unit. The integration engineer has to find the matching calls.

Both are Zoom Rooms operations in the Zoom Phone API. Giving a room numbers is a POST, `assignPhoneNumberToZoomRoom`, which assigns phone numbers to a Zoom Room identified by `{roomId}`. Taking one away is a DELETE, `UnassignPhoneNumberFromZoomRoom`, which removes a phone number from a Zoom Room and identifies that number in the path through `{phoneNumberId}`.

```
POST   /phone/rooms/{roomId}/phone_numbers
DELETE /phone/rooms/{roomId}/phone_numbers/{phoneNumberId}
```

The engineer sends the first for the shipping office and the second for the break room, each under the base URL `https://api.zoom.us/v2`. The operations are listed in the rest-api skill of the Zoom plugin in anthropics/knowledge-work-plugins.